**A gateway boot warning that is normal on GKE with Workload Identity**

On startup, Claude apps gateway warns that the metadata endpoint is reachable and proposes applying an egress NetworkPolicy. If the gateway runs on a GKE cluster that uses Workload Identity to give pods a Google service account's credentials, this warning describes the intended state. The pod obtains those credentials from the metadata server, so cutting off access would leave it without them. Whatever egress NetworkPolicy you apply on that cluster, leave the metadata server's address, `169.254.169.254`, unblocked.